# Reference: Claude Code environment variables touched in versions 2.1.49 to 2.1.63

Anthropic's Claude Code reads a number of environment variables. The table lists those that were added or changed in this run of releases.

| Variable | Version | Effect |
|---|---|---|
| `CLAUDE_CODE_SIMPLE` | 2.1.49, 2.1.50 | Simple mode, changed in both releases |
| `CLAUDE_CODE_DISABLE_1M_CONTEXT` | 2.1.50 | Disables 1M context window support |
| `CLAUDE_CODE_PLUGIN_GIT_TIMEOUT_MS` | 2.1.51 | Configures the plugin marketplace git timeout |
| `CLAUDE_CODE_ACCOUNT_UUID`, `CLAUDE_CODE_USER_EMAIL`, `CLAUDE_CODE_ORGANIZATION_UUID` | 2.1.51 | Let SDK callers provide account info synchronously |
| `ENABLE_CLAUDEAI_MCP_SERVERS=false` | 2.1.63 | Opts out of making claude.ai MCP servers available |

Simple mode grew in one direction and shrank in another. In 2.1.49 it gained the file edit tool alongside the Bash tool, which allowed direct file editing. In 2.1.50 it also began disabling MCP tools, attachments, hooks and CLAUDE.md file loading, for what the changelog calls "a fully minimal experience."

The plugin timeout variable arrived together with a new default: the marketplace's git timeout went from 30s to 120s.

The three account variables addressed a race condition in which early telemetry events lacked account metadata.

One older variable lost a role in 2.1.51. Skipping the login shell (the `-l` flag) in BashTool previously required `CLAUDE_BASH_NO_LOGIN=true`. That release made the skip the default when a shell snapshot is available, which improved command execution performance.

The opt-out from claude.ai MCP servers takes the value `false`:

```bash
ENABLE_CLAUDEAI_MCP_SERVERS=false claude
```